`--system-prompt-file <path>` and `--append-system-prompt-file <path>` are the arguments through which self-hosted runners on Claude Code v2.1.281 or later pass the control plane's prompts to a wrapper. The runner writes each prompt to a file in `CLAUDE_CONFIG_DIR`, the session's config directory. Before v2.1.281, it passed `--system-prompt <text>` and `--append-system-prompt <text>` inline. A wrapper script or `command` hook must not drop or rewrite the flags, since a session that loses one runs without the instructions sent for it. This line forwards them:

```bash
exec "$CLAUDE_RUNNER_CLAUDE_BIN" "$@"
```

Self-hosted environments are in public beta on Team and Enterprise plans.